**A Zoho Books close, step by step**

This timeline shows where the month-end-prep skill of Anthropic's Small Business plugin handles a Zoho Books ledger in its own way.

**Step 2: the attention count.** Claude calls `list_bank_accounts` with `filter_by=Status.Active`. Beside `current_balance` and `bank_balance`, each bank or cash account returns `uncategorized_transactions`, the number of bank-feed lines still waiting for the owner to code them. The step reports that number by account, in this format:

```
Uncategorised bank transactions:   9 across 2 accounts (Operating 7, Savings 2)
```

The connector cannot list the individual lines. Claude gives the owner the count and the account, and says that the lines are categorised in Zoho Books under Banking → account → Uncategorized before the close advances.

**Step 3: processor settlements.** A payout cannot be found as a ledger line, because the connector offers no list of bank transactions. The step goes straight to the CSV match in the skill's paypal-settlements.md file, setting the processor's settlement report against a bank statement uploaded by the owner. Claude asks for that statement together with the Profit and Loss export.

**Step 4: duplicates.** Invoices and expenses are scanned separately under the rule used for Xero. A pair is flagged when it has the same `customer_name` (invoices) or `vendor_name` (expenses), the same `total` within 0.01 in the base currency, dates within 5 calendar days, and both documents unpaid or one paid inside the window. Documents with `recurring_expense_id` or `recurring_invoice_id` set are the usual false positive, so Claude shows the id.

**Step 6: summary.** The "Needs attention" row of the summary block carries the uncategorised count.